Can a Claude Enterprise organization refuse an upload without its security server receiving the file itself? It can, by deciding from the file's Microsoft Purview sensitivity labels (MIP labels), with **Send file content** left off. Coverage has limits: some uploads and some routes by which content reaches Claude go unchecked, so the reach is narrower than that of the conversation-level hook. The capability belongs to file checks, a beta part of Inference hooks.